Now and then, after a network blip, a language tutoring app never grades one exercise, and other times it grades the same exercise twice.

Both symptoms come from how a client joins a Claude Managed Agents session. Open the live stream first and read the history second, so no event can slip into the gap between them. The two overlap, so filter repeats by event ID. In Python, with the async beta sessions interface:

```python
def track(event):
    if event.id in seen:
        return
    if event.processed_at:
        seen.add(event.id)
    ...

async with await sessions.events.stream(session.id) as stream:
    async for event in sessions.events.list(session.id):
        track(event)
    async for event in stream:
        track(event)
```

`seen` is a set, and an ID joins it only when the event carries a `processed_at` value. The same order applies to the first connection and to every reconnection.